An identity engineer at an insurance broker tests a new server in Claude Desktop, and Microsoft Entra stops the sign-in with error `AADSTS9010010`.

Entra is rejecting the OAuth `resource` parameter that Claude Desktop sends at sign-in. For that case only, a managed MCP server set to **Bring your own client** offers **Omit resource parameter**. Set to **On**, it makes Claude Desktop send no `resource` parameter for that server. In an MDM or bootstrap configuration, the equivalent is setting `oauth.omitResource` to `true`.

The setting carries a risk. Claude Desktop then names the API that the token is for only through **Scope**, and it doesn't check that the scope belongs to this server. If he enters another API's scope, Entra can issue a token for that API, and Claude Desktop sends it to this server. He enters a scope of this server's own API.